**All my Managed Agents tools use `permission_policy: { type: 'auto' }`, so I can skip writing confirmation code entirely, correct?**

Not safely. In Claude Managed Agents, two policies can leave a tool call waiting on your client. `{ type: 'always_ask' }` is the obvious one. `{ type: 'auto' }` also does it when the server reaches no determination about a call. In both cases the tool-use event carries `evaluated_permission === 'ask'` and needs a `user.tool_confirmation` in reply.

That shared value is why the gate belongs on the event and not on the policy you configured. A client that assumes only `always_ask` tools ever ask will leave undetermined `auto` calls unanswered. In TypeScript, after confirming that the event is `agent.tool_use`, `agent.mcp_tool_use` or `agent.custom_tool_use`, test this:

```ts
if (event.evaluated_permission === 'ask') {
  // covers always_ask and auto with no determination
}
```